Nothing exists at `/tmp/gha-jwt` when a recycling-pickup service's GitHub Actions job reaches its deploy step. The developer set `ANTHROPIC_IDENTITY_TOKEN_FILE` to that path but never wrote a token there.

Under Workload Identity Federation, the job authenticates `ant apply`, the `ant` CLI command that syncs Claude API resources with files, using an OIDC identity token issued by GitHub. The job needs the `id-token: write` permission to request one, and a step ahead of the apply has to save it:

```yaml
- name: Fetch GitHub OIDC token
  run: |
    curl -fsS -H "Authorization: Bearer $ACTIONS_ID_TOKEN_REQUEST_TOKEN" \
      "$ACTIONS_ID_TOKEN_REQUEST_URL&audience=https://api.anthropic.com" \
      | jq -r .value > "$ANTHROPIC_IDENTITY_TOKEN_FILE"
- name: Apply
  run: ant apply --yes .
```

The request appends `&audience=https://api.anthropic.com` to GitHub's token URL and sends the request token as a bearer header. `jq -r .value` pulls the token out of the response, and the redirect writes it to the file.